Three fast tests help show whether a Zoom Meeting SDK integration in React Native is working. The first checks that init and auth pass before the app tries to join or start. The second runs join/start to completion once on the target platform and looks for stale state. The third confirms that audio, video and share controls react to expected events. The partner-built Zoom plugin for Claude calls these its quick probes in the Meeting SDK React Native 5-Minute Preflight Runbook.